A browser that opens the first time a Claude Desktop request uses the Nutrient API is expected behavior for one document-processing extension. The browser is there for OAuth, an authorization protocol, and the extension launches it at that first Nutrient API request. According to the Claude marketplace, the extension that works this way is Nutrient DWS, which processes, signs, redacts and transforms documents using Nutrient.